Looping over 80 supplier invoices, an agent's script in a catering company's purchasing tool catches every failed call and simply tries the next invoice. Late in an expensive session, one call returns an error, the script moves on, and shortly afterward the script is gone.

This is how a session budget cap looks from inside a script in Claude Managed Agents with async tools (beta, header `managed-agents-2026-04-01`). At the cap, new calls don't run, and the first new call that a script makes gets an error. That error alone doesn't end the script, and its open calls can continue. A further call after the error changes things: the server waits until the script's open calls have results and then ends the script. Catch-and-continue logic triggers exactly that, so retrying at the cap doesn't process the remaining invoices.